`user.tool_result` and `agent.tool_result` are two event types that can appear among a session thread's events in the Claude API's beta endpoints for Amazon Bedrock. Either one can carry the result of a built-in tool call, so client code should handle both. The guidance applies to List Session Thread Events and to Stream Session Thread Events alike:

```
GET /anthropic/v1/sessions/{session_id}/threads/{thread_id}/events
GET /anthropic/v1/sessions/{session_id}/threads/{thread_id}/stream
```